**Skills taught in Claude Academy's scientist course?**

Three abilities are listed as outcomes of AI Fluency for Scientists (beta), the Claude Academy course for life scientists. First, you learn to get help analyzing sensitive data without sharing the data itself. Second, you learn to ask for answers you can check, meaning answers that show the code, the assumptions and the sources behind them. Third, you learn to hand off a whole workflow to an AI and then test whether you can trust what comes back. Most of the course's 40 lessons practice these abilities as exercises in Claude rather than as reading.